**Q: My MCP client gets `tools/list` back in several pages. Do I stitch them together and cache the whole list as one object?**

Treat each page as its own cache entry. In the Model Context Protocol (MCP) specification, version 2026-07-28, every page of a paginated list result is an independently cacheable response, which matches how HTTP `Cache-Control` handles paginated resources.

The cache key supports this design. A cached MCP response is identified by the request method plus the parameters that affect the result, and for paginated list requests that includes the `cursor`. Page one and page two therefore have different keys, and a client MUST NOT serve a cached response for a request whose method or parameters differ from the one that produced it.